**Q: Every landing page I get from an AI seems to look alike: same font, purple everywhere. Is that a known pattern, or am I imagining it?**

You are not imagining it. Anthropic's article "Improving frontend design through Skills", dated November 12, 2025, says that an LLM asked for a landing page with no guidance will almost always conform to three things: Inter fonts, purple gradients on white backgrounds, and minimal animations. Anthropic treats this as a real problem for developers who build customer-facing products. In its account, the generic look undermines brand identity, and it makes an AI-generated interface "immediately recognizable—and dismissible." The claim concerns unguided requests; the same article says results improve once the prompt gives direction.